**Pub/Sub subscription for EFS alerts**

A Pub/Sub subscription is the piece that turns EFS bucket messages into alerts. In an Enterprise Frontier Safeguards (EFS, beta) setup for Claude on Google Cloud, a bucket with notifications configured sends a message to the `efs-cases` topic for each new or updated file under `review-cases/` or `review-notices/`. The platform creates the subscription itself, for its ticketing or on-call tool, in order to be alerted.